Suppose a command-line script written in PHP asks `claude-opus-5-6` for a short story and should react while the answer is still being produced. The script needs a value it can loop over with `foreach ($stream as $event)`, where every iteration yields one event from the Claude API. The Anthropic PHP SDK returns that value from `$client->messages->createStream(...)`. The named-parameter call below works on v0.5.0 or later.

```php
$stream = $client->messages->createStream(
    model: 'claude-opus-5-6',
    maxTokens: 64000,
    messages: [['role' => 'user', 'content' => 'Tell a short story about a lighthouse']],
);

foreach ($stream as $event) {
    // react to $event
}
```